**New here. What is extended thinking, and can I shut it off in VS Code? I looked in the model picker and didn't find it.**

Extended thinking lets Claude spend more time reasoning through complex problems. In the Claude Code VS Code extension, the control for it is in the command menu: type `/` in the prompt box at the bottom of the chat panel, then turn off the **Thinking** switch.

This works only on models that allow extended thinking to be turned off. The model picker, which you open by clicking the model's name or typing `/model`, is where you switch models and find the **Effort** and **Ultracode** controls when the model supports them.